**Q: We run two separate Claude Enterprise organizations under one company. I disabled Anthropic's feature and tips emails in the first, so the second is covered too, right? Also, will staff be told I did this?**

No on both counts. "Email updates from Anthropic" is scoped to a single organization, so a company with more than one organization has to change the setting in each of them. Have an Owner or Primary Owner of the second organization turn it off there too. The setting also applies to email only.

As for your staff, members are not notified when the setting changes, whether you turn it off or on. If you want people to know why the emails about new features, tips, and occasional offers stopped, tell them yourself.